Librarians report that their cataloguing agent sometimes ignores the house rules for subject headings, although the eval gives those rules top marks. The developer checks the eval runner and finds that it pastes the rules file into the system prompt for every case, which the production app never does.

That wiring answers only whether the file's content is good. To also test "does the model find and use it?", the eval should load the skill (the instruction file that the agent reads) through the app's real skill-discovery path.

The `/claude-api hillclimb` workflow treats both wirings as valid for a Claude app, and asks which is wanted whenever the tuning target is a skill or instruction file, because they measure different things. Having picked discovery, the developer changes the runner to match. Otherwise each round would score the injected version.